`client.organization.service_accounts.create` in the Anthropic Python SDK adds a Workload Identity Federation service account, the non-human identity that federated tokens act as, through the Claude Admin API. It takes a `name` and an `organization_role` of `developer`, and needs an `org:admin` OAuth access token. The response is the new account, whose fields include `id` (`svac_...`), `name`, `organization_role`, `created_at` and `type`, set to `"service_account"`.

```python
import anthropic

client = anthropic.Anthropic()
service_account = client.organization.service_accounts.create(
    name="inference-worker", organization_role="developer"
)
print(f"id: {service_account.id}")
```